**Prompt cache sharing between workflow agents**

Prompt cache sharing in a Claude Code dynamic workflow lets one agent read the cache that another agent in the same run created. It works when two agents match on six things: model, effort level, agent type, tools, output schema, and working directory. Agents that match on all six build an identical prefix of tools and system prompt. Timing matters too: the later agent has to start after its matching sibling's response has begun, and then its very first request reads that sibling's cache.